An Owner might want members to use the generally available cloud scheduled tasks in claude.ai chat and Claude Cowork (which apply to Enterprise plans with Chat and Cowork unified turned on) while keeping them away from the research preview version in Claude Code. The organization toggle cannot make that split. On Team and Enterprise plans both kinds require the same switch to be on: the scheduled tasks toggle under **Organization settings > Capabilities > Remote sessions**.